**Why does the upgrade backup for self-hosted Claude Managed Agents need an encryption key?**

*I'm new to running self-hosted Claude Managed Agents. I expected the pre-upgrade backup to be a plain `pg_dump`. Why is there a key involved, and how do I get one?*

A dump of that database contains the full history of every session as readable plain text, so the backup is encrypted before it's saved. The tool for this is `age`, version 1.4.0 or later, and it uses a key pair called the backup key. If you don't have a backup key yet, generate it with two commands:

```bash
age-keygen -o cma-backup.agekey
age-keygen -y cma-backup.agekey > cma-backup.agepub
```

The first command writes the private key to `cma-backup.agekey`. The second derives the public key from it and saves that as `cma-backup.agepub`. The same commands apply to Kubernetes and Docker Compose deployments.